**Template: pull request description for a preserved thinking fix**

Use this outline when a branch comes out of `/claude-api preserved-thinking-migration`, the `claude-api` skill subcommand in Claude Code for code that calls the Claude Messages API.

**Why this change exists.** Tell reviewers the rule. Under preserved thinking, a `thinking` block loses its validity when the `system` prompt, the `tools`, or a message before it is altered. Those three together are the prefix. The subcommand was run in the repository that builds the requests, and its billed test traffic was approved before being sent.

**Where the prefix was edited.** Paste the list from the Find step. Mention that the list comes from a few captured multi-turn sessions of our own, in which consecutive requests were diffed.

**What the edits cost us.** Copy the Measure results. The captured sessions were replayed with `"drop_block"`, which shows the conversations that lost `thinking` blocks, the turn of each loss, and why it occurred.

**What was changed.** Give one line per edit, naming the pattern that replaced it. The Fix step takes its patterns from "Change tools or instructions without failing the prefix check". It measures again after each single fix, so every line has its own measurement behind it.

**Before and after.** Include the summary from the closing Report step: each cause, the change made for that cause, and both counts.

**Eval comparison (only if the project has an eval).** Attach the scores and token usage that the skill compared with and without dropped `thinking` blocks. Delete this heading when the project has no eval.